# If-then guide: a math tutor that uses thinking with Claude prompt caching

A tutoring app on the Claude Messages API caches three levels of its prompt: tools, system and messages. It also uses thinking, where Claude reasons in thinking blocks before it answers. Each choice below has a cache consequence.

**If a hard problem tempts you to change the thinking mode or, in extended mode, `budget_tokens`,** expect to lose the messages cache on any model, since this configuration is rendered into the prompt. Tools and system are lost as well only on models that place the configuration ahead of them.

**If you want more or less effort on one turn,** note that a different `output_config.effort` value can invalidate message blocks, and on some models tools and system too. On a model with per-message effort, send the change in a `role: "system"` message inside `messages`, which leaves the cached prefix intact. Spelling out the model's default effort is the same as omitting it and invalidates nothing.

**If the student types a reply rather than the app returning a tool result,** tools and system remain cached, and the rest depends on the model. Thinking blocks are preserved by default on Claude Opus 4.5 and later Opus models, Claude Sonnet 4.6 and later Sonnet models, Claude Haiku 5.5, and every Claude Fable and Claude Mythos model, so messages stay cached there. Any other model strips the previously cached thinking blocks and removes the messages that follow them from the cache.

**If you store the transcript and replay it,** return the thinking blocks that the receiving model can read exactly as received. When the API drops a block that isn't preserved on a request, that request's prefix differs from the block's position onward, and only the messages cache is invalidated.